Whether Claude Code's default behavior should remain decides which system prompt flag a `claude -p` run needs. Replacing the default prompt entirely has a side effect: the git status snapshot is missing when the run starts. That full replacement is done with `--system-prompt`. If you only want extra instructions on top of the defaults, such as telling Claude to review as a security engineer, use `--append-system-prompt`.